**Leaving a Zoom meeting from an Electron app**

Leaving the meeting is only part of the final work for a desktop Electron app with Zoom embedded in it. The app is also expected to carry out explicit cleanup of the Zoom Meeting SDK, as the partner-built Zoom plugin for Claude lays out the process. Together, the exit and the cleanup form the last of five steps in the typical flow of that plugin's Electron Meeting Embed use case, published in anthropics/knowledge-work-plugins.